Anything an LLM (large language model) generates should always be checked for correctness, because neither the generated outputs nor the data carry a guarantee of being right. That warning appears in the README of the S&P Global Plugin, which supplies its skills as-is. The same README treats the skills as a place to begin and asks each firm to reshape prompts, outputs and workflows around its specific processes, templates and data needs.